The slow-command reminder gives Claude Opus 5.6 two techniques and a set of limits. Sent as a system message, it tells the model to split slow commands such as test suites into parts that don't depend on each other and run them at the same time in one tool call. Scripts written to check or measure something should finish in about a minute, unless a reliable answer needs a longer run. Every usual test and check still runs just as often, slow ones included. Shortcuts that could overload the computer, damage the user's project, or make results less reliable are forbidden.